# Comparing Three Uses of the Moneytree Plugin for Claude

The Claude marketplace listing for Moneytree, a plugin for exploring personal financial data, describes several uses. Three of them are compared here: tracking spending, planning ahead and reviewing investments. Each pairs something that the user learns with something that the user can then do. All of the claims below are the listing's own.

| Listing heading | What the user sees or learns | What the user can then do |
|---|---|---|
| "Track spending and save" | Exactly where money goes across every account | Cut back on what they don't need |
| "Plan ahead with confidence" | Whether they are on track to stay financially healthy | Prepare for milestones, from marriage to kids to retirement |
| "Make the most of your investments" | How their portfolio is performing | Explore how rebalancing could change risk and return |

The three differ mainly in what they examine. Spending tracking is about outgoing money, and its scope is every account. The aim that Moneytree attaches to it is saving, achieved by trimming what isn't needed.

Planning looks forward. It addresses whether the user is on course to remain financially healthy, and the listing names marriage, kids and retirement as the span of life events that a user might prepare for.

Investment review centers on the portfolio. It begins with performance and moves on to a what-if question, namely how rebalancing the holdings could shift both the risk and the return.